**When a modified GPLv3 program must show legal notices in its interface**

A person conveying a modified GPL-licensed program is not obliged to add legal notices to interactive interfaces of the original Program that did not display them. Apart from that exception, every interactive user interface of the modified work has to show what the license calls Appropriate Legal Notices, which cover copyright, lack of warranty, permission to convey and how to view the license. The rule is section 5(d) of the GNU General Public License v3.0, which Anthropic's anthropics/skills repository includes among its third-party notices as the license for FFmpeg 7.0.2.